**Do I need a separate stream parser for server tools?** My code already handles streamed client tool calls, and I'm adding web fetch.

Mostly no. Server-tool events on the Claude API arrive in the same server-sent events (SSE) stream as everything else. When Claude calls a server tool directly, its `server_tool_use` block streams the way a client `tool_use` block does: a `content_block_start` event first, then `input_json_delta` events. Your existing accumulation logic applies.

The new piece is the result block, such as `web_fetch_tool_result`. It comes whole inside one `content_block_start` event and has no deltas, so read its content from that event instead of waiting for fragments. Individual tools may have their own event names where they differ.